**Q: I set `DISABLE_AUTOUPDATER=1` on our shared machines to freeze Claude Code at one version, yet a colleague upgraded it anyway. Is the variable broken?**

It worked as designed. `DISABLE_AUTOUPDATER=1` stops only the automatic updates that Claude Code performs in the background. The manual `claude update` command keeps working, so anyone at the terminal can still upgrade that way.

To block both routes, automatic and manual, use the `DISABLE_UPDATES` variable instead.

`DISABLE_AUTOUPDATER` fits when you want to choose the moment of an upgrade yourself and then run `claude update`. To apply it on every launch, add it to a settings file such as `~/.claude/settings.json`:

```json
{
  "env": {
    "DISABLE_AUTOUPDATER": "1"
  }
}
```